**Avoiding repeated authorization round-trips in MCP**

If a Model Context Protocol (MCP) server reveals missing scopes one at a time, the client goes through several authorization round-trips for one operation, and the user experience suffers. The 2026-07-28 MCP authorization specification for HTTP-based transports describes this as challenging incrementally. Working out the needed scopes dynamically, from the specific request's arguments and context, is permitted, as long as the result goes out all at once. The SHOULD-level recommendation is to put every scope the current operation requires into a single challenge.